**Writing an AI governance policy without costly consultants**

Expensive consultants are not required for a nonprofit to get a thorough AI governance policy. The work divides into two contributions. Someone inside the organization supplies an understanding of its mission and values, while the research into regulations and nonprofit-specific issues can be handled by Claude. One step still belongs to a lawyer, who should review the finished policy against the rules of the organization's jurisdiction prior to a board vote.